**Q: We're on an Enterprise plan. I was told there's now an API route to read what happened in Claude Tag sessions from Slack, though only in beta. True?**

True. The Claude Code 2.1.323 changelog announced that Claude Tag sessions started in Slack were added to the Compliance API. Through it you can list those sessions and read their transcripts. Two conditions come with the announcement: it is for Enterprise plans, and it is in beta. It covers Claude Tag sessions started in Slack specifically.